**Faster Bash on a slow Windows PC, but `ssh` with a passphrase key stopped working**

*Question:* My old Windows machine takes ages to open Git Bash. After updating Claude Code, Bash commands feel quicker, which is great, but `ssh` now has trouble with my passphrase-protected key. Are these connected?

*Answer:* They likely are, since both came in the same change. Claude Code 2.1.348, released December 15, 2026, improved Bash command speed on some slow Windows PCs where Git Bash takes over 10 seconds to start. The improvement brought a new requirement: on those PCs, `ssh` needs an SSH agent for keys with a passphrase. Use an SSH agent for your key to meet it.